**From Code Analysis to an Executive Assistant: PwC's Use of Claude Skills and Plugins**

PwC, the professional services firm that offers audit, tax and consulting services, found a use for Claude Code well outside software development. Ussama Baggili, the partner who leads its legacy and mainframe modernization practice, described how this happened in a customer Q&A with Anthropic.

The starting point was analyzing old, undocumented client systems. Baggili says that with Claude Code, work that used to take six weeks now takes about two and a half days. That result prompted him to look for other uses, and he put the question this way: "If it can do this, can it also produce all this daunting work that we don't care to do?"

His team's answer was to systemize PwC's proposals and offerings, meaning to package them into a set way of working. The tools for that packaging were Claude skills and Claude plugins. By Baggili's account, the outcome was "essentially an executive assistant in Claude Code."

He describes the assistant by what goes in and what comes out. The input is a question, and he says it can be any question. The output is a deck that carries PwC's branding and includes diagrams, workflows and content, produced in minutes. These descriptions of scope and speed are Baggili's own.

The assistant did not stay within the team that built it. Baggili said the team also began giving it to PwC's leaders, so that they could put it to use across the organization.